**Q: I figured a course would teach prompt writing first and testing later. Is that how the Claude Academy Vertex AI course is ordered, and what does the prompt writing part include?**

The order is the reverse. In "Claude with Google Cloud's Vertex AI", the "Prompt engineering techniques" module comes after the prompt evaluation module, so the lesson that follows the quiz on prompt evaluation is "Prompt engineering". After that introduction, four lessons each take one technique: "Being clear and direct", "Being specific", "Structure with XML tags" and "Providing examples". The module ends with its own quiz on prompt engineering techniques, and tool use is the next topic.